**There's an evaluation tool I'd like to point at Claude Platform on AWS. Its settings offer a bearer token field and nothing for AWS credentials. Options?**

Give it a short-term API key, a time-limited token generated from your AWS credentials. This is the intended route whenever a credential must be handed to a separate process, such as an LLM gateway, a serverless function, or a tool like yours that supports bearer tokens but not SigV4 (AWS Signature Version 4 signing). It replaces provisioning a long-lived key in the AWS Console.

Generate the token in the process that holds the AWS credentials, then pass it to the tool. If the calling process could generate the token locally, it already has SigV4 credentials, and SigV4 is usually the simpler choice for Claude Platform on AWS.